One overall score from an eval run cannot show what happened in a failing case, which model handled it, or how many tokens it consumed. Tuning a Claude-powered app calls for that detail, so each case needs its complete transcript stored along with the `model` field, the grade dict, and the `usage` field with its input, output and cache token counts. `/claude-api hillclimb` makes recording all four mandatory for each case in each run and does not accept an aggregate alone.